**When a Free, Pro or Max conversation can feed model improvement**

A chat or coding session can be used by Anthropic, including for improving its models, through any one of three routes. Two depend on the person's decision: allowing the data to be used to improve Claude, or otherwise opting in to training explicitly. The third is a flag for safety review on the conversation. These routes make up Anthropic's training policy for consumer Claude accounts, meaning Free, Pro and Max, along with Claude Code sessions run from those accounts.